**`read_only`, `created_at` and `updated_at` on a Claude Tag Bundle Domain**

`read_only`, `created_at` and `updated_at` are fields of a Bundle Domain, the network rule returned by the beta Claude API endpoint Create Bundle Domain for a Claude Tag Bundle. `read_only` is true when this API cannot update or delete the rule. The two timestamps are date-time strings for creation and last change. In Anthropic's example response, `read_only` is `false` and the times are equal:

```json
"created_at": "2026-12-01T17:00:00Z",
"read_only": false,
"updated_at": "2026-12-01T17:00:00Z"
```